**Q: I thought XML tags in a Claude prompt were only for documents. Should the task description stay outside them?**

It doesn't have to. Your instructions are a part of the prompt like any other, so they can get their own pair of XML tags, the angle-bracket labels that show Claude what each part is. A pair such as `<instructions>` and `</instructions>` sets them apart from the documents Claude should read:

```text
<instructions>
Summarize the new text of our returns policy in two sentences
for the help center. The old text is there for background.
</instructions>
```

In a Claude Platform app that summarizes a returns policy, this block would be followed by `<old_policy>` and `<new_policy>` sections, so each of the three parts is labeled separately.